A repository's `.claude/settings.json` and `.claude/settings.local.json` can't use OpenTelemetry exporter variables to turn Claude Code telemetry on, choose where it goes, or capture content, because Claude Code ignores those variables in both files. Put them in managed settings instead, or have each developer set them in their shell or in `~/.claude/settings.json`. One exception remains: a repository can set an exporter selector to `none` to turn a signal off, unless managed settings, a `--settings` file, or the launch environment sets that variable.